A property-management platform starts a Claude Managed Agents session for each maintenance request. To link a session back to his own records, a developer has been cramming the building, unit and ticket number into the session's `title`. He now plans to attach twelve separate labels.

The session's `metadata` field is the place for labels, since it holds user-provided key-value pairs. It allows a maximum of 8 keys, so twelve labels will not fit.

He can keep up to 8 of the most useful pairs, such as a ticket ID and a building ID, and look up the remaining details in his own database through the ticket ID. That frees `title` to be a human-readable name. If a label changes while the request is being handled, a session update can override `metadata`.